**The investigation-query Skill in the Employment Counsel Plugin**

Anthropic's claude-for-legal repository on GitHub contains the Employment Counsel Plugin, whose directory name is employment-legal. The plugin supports in-house employment law workflows, and its README states that every output is a draft for attorney review rather than a legal conclusion. One of its skills, `investigation-query`, deals with internal investigations that are still open.

The skill works against an investigation log, which is the record of entries kept for a matter. It answers four kinds of question about that log: what witnesses said, where their accounts conflict, what gaps exist in the record, and what the strongest evidence is on each issue. Its description names the situation it is built for: "Use when the attorney needs to query the investigation record without re-reading every entry." An attorney who has one specific question can put it to Claude instead of going back through the log from the first entry to the last.

The skill file itself is short, because most of the method is kept elsewhere. Its first instruction tells Claude to load a separate reference skill called `internal-investigation` and to run that skill's Mode 3, which is labeled Query. The reference skill holds the detailed log-query process, the citation rules, and the templates for flagging gaps. A note at the end of `investigation-query` says to load the reference skill before doing substantive work, so Claude is told to have those rules and templates in hand before it starts analyzing the log.